**Q: Does uploading a Claude Enterprise plugin again overwrite the earlier build?**

It doesn't. Versions are immutable, so each upload adds a new one, whether it arrives through the Plugins API, claude.ai or a Git synchronization.

The plugin tracks its versions with two pointers. `latest_version_id` names the newest version, and `served_version_id` names the one members receive. A third field, `served_version_pinned`, defaults to `false`, and in that state the served version normally follows the newest. "Normally" matters, because with content scanning on, some versions can wait for their scan first.

Here a plugin is pinned, with a newer version stored but not served:

```json
{
  "served_version_id": "pluginver_01Km7tL4pR9xF5sU2zV3jP6q",
  "served_version_pinned": true,
  "latest_version_id": "pluginver_01Jd5sK2nQ8wE4rT6yU1iO3p"
}
```